**Deleted file IDs in the Files API**

A file ID from the Files API, the part of the Claude API that stores uploaded files, stops working once its file is deleted. A request that names the ID of a deleted file fails with a 404 error. The deleted file can't be recovered. To avoid this failure when replacing a file such as an employee handbook, upload the new version and switch requests to its new file ID before deleting the old file.